Grab sees Claude as the long-term foundation for its merchant support ecosystem, according to Anthropic's case study. At the time of the case study, the company planned to expand the capabilities of its Merchant AI Assistant and to streamline development through standardized infrastructure, so that multiple engineering teams could contribute innovations more efficiently. Grab was also exploring MCPs for its backend infrastructure to accelerate new feature implementation across teams.